**Q: Where should credential rotation live? I was going to let the agent archive its vault and create a fresh one mid-session in its `limited` sandbox.**

Run both steps from your own machine, CI or servers. In Claude Managed Agents (beta), the sandbox restrictions don't block archiving or deleting a vault or vault credential with the session's organization's key, so the first step can succeed from a `limited` cloud sandbox. After it does, the credential can't be used again, and for a vault that means every credential in it.

The second step is the risk: creating the replacement from the sandbox can fail with any key, whichever organization owns it. You could end up with the old credentials unusable and no new ones in place.